**Architecture decision record: adopt customer-owned storage, defer the customer-managed key**

**Context.** We are setting up Enterprise Frontier Safeguards (EFS), a beta feature, on Claude Platform on AWS. Planning covers three steps: organization access, customer-owned storage (our own Amazon S3 bucket), and a customer-managed key. The key is the only optional one.

**Decision.** We will use one bucket for this Anthropic organization alone, and we will not attach a customer-managed key in the first pass.

**Reasoning on the key.** Attachment is permanent. It also turns off some features, and it can permanently turn on Access Transparency, which records Anthropic personnel access to the data it covers. We want to study which features are affected before taking a step with no way back.

**Consequences of the bucket.**

- *Partly reversible.* We may change the bucket later. We may also stop using it, but the workspace then comes off EFS.
- *Not shared.* The bucket is planned for one Anthropic organization only.
- *Access Transparency.* Deferring the key doesn't avoid it, because customer-owned storage can also turn it on permanently.
- *Review work.* Customer-owned storage needs Anthropic Human Review to be off, so people in our organization must review Safety Cases.

**Cost.** No EFS fee comes from Anthropic. Our cloud provider will bill storage, reads, writes, key operations and any applicable network transfer. Transfer costs can be affected by the fact that Anthropic accesses the bucket from its own regions. We will set the workspace's **AWS region** to `us-east-2`, the optional value Anthropic recommends for avoiding network transfer costs.